**Q: If I tell my Claude agent to stop narrating between tool calls, will it get faster? Seems like an easy win.**

It may not. The Claude Cookbook's latency optimization eval (published November 2, 2026) tested this on an insurance claims desk agent running Opus 5.5 at medium effort. The system prompt gained an instruction to write no text outside tool calls: no plans, notes, summaries or explanations. Median latency (p50) went from 6.2s to 6.0s, and 90th-percentile latency (p90) went from 11.8s to 12.0s. Neither change was significant. The instruction had little to cut, because Opus 5.5 wrote the same amount on its way to the answer with or without it. Measure it on your own workload before counting on a speedup.